Olu runs operations for a print shop whose desktop software takes a long time to export files. He wants to know how an automated session can pause while the export finishes, and how long one pause may last. In the computer toolset of the Claude Messages API, the `wait` action waits for a specified duration. Its input type, `ComputerWaitInput`, has a single field, `duration`, a number measured in seconds with a maximum of 300.

```json
{
  "duration": 45
}
```

This input describes a 45-second wait. It is carried by a `ComputerWaitToolUseBlock`, which has `type: "tool_use"`, `name: "wait"` and `toolset_name: "computer"`. The unit matters to Olu's developer, who is used to milliseconds: a `duration` of 300 means five minutes, and a value such as 600 exceeds the limit.